**Q: Where do the error classes live in anthropic-sdk-typescript?**

That depends on whether the class is for an HTTP status or for an error code. In the Anthropic SDK for TypeScript (`@anthropic-ai/sdk`), the class for a status is in `src/core/error.ts`.

Where the API spec declares error codes, which name a specific failure, there is also a class for each code. That class extends the class for its status, and it sits in the resource file that has its details type. So look in `src/core/error.ts` for status classes and in the relevant resource file for code classes. Both kinds are generated from the spec, and the repository's CLAUDE.md says not to hand-write one, since a new one is a spec change.